**Architecture decision record: model choice for an engineering-drawing reviewer**

**Status:** accepted, based on the Claude Opus 4.8 launch of May 28, 2026.

**Context.** The product reads scanned drawings together with long specification documents and writes detailed review reports. Customers deploy on different clouds, and the current version runs on Claude Opus 4.7.

**Decision.** Adopt Claude Opus 4.8 (`claude-opus-4-8`), which Anthropic described at launch as its most capable model.

**Reasons.**
- *Input size.* The context window, the amount of text the model can take into account at once, was 1M tokens by default on the Claude API, Amazon Bedrock, Google Cloud and Microsoft Foundry.
- *Report length.* Output could reach 128k tokens.
- *Images.* High-resolution input went up to 2,576 pixels on the long edge. Claude Opus 4.7 had the same ceiling, so the scan-resizing step stays as it is.
- *Feature continuity.* Claude Opus 4.8 shipped with the same tools and platform features as Claude Opus 4.7. Computer use, task budgets and the advisor tool each added support for it that day.

**Constraints accepted.**
- Fast mode for Claude Opus 4.8 did not share the reach of the 1M window. It was a research preview offered on the Claude API only, so the Bedrock, Google Cloud and Foundry deployments cannot be designed around it.
- Sampling cannot be tuned. Giving `temperature`, `top_p` or `top_k` a non-default value produced a 400 error on Claude Opus 4.8, matching Claude Opus 4.7. The proposed "consistency slider" that would have lowered `temperature` is dropped from the design.